**Q: Top-level `await` in an MCP-app widget script: safe or not?**

Not everywhere. The `build-mcp-app` skill in Anthropic's `mcp-server-dev` plugin reports that top-level `await` throws in older iframe contexts, the iframe being the sandboxed frame in which the host runs the widget. Its fix is to wrap the module body in an async IIFE, an immediately invoked function expression declared `async`, so every `await` sits inside a function. The skill's widget template is shaped this way, with `App` taken from the inlined ext-apps bundle:

```js
const { App } = globalThis.ExtApps;
(async () => {
  const app = new App({ name: "…", version: "…" }, {});
  // …
})();
```